**Q: Repo has a Dockerfile and a compose file. Which MCP server does claude-code-setup point to?**

Docker MCP. The claude-automation-recommender skill in the claude-code-setup plugin lists it as best for container management in `mcp-servers.md`, its reference on MCP (Model Context Protocol) servers, which connect Claude to external tools and services. A Docker Compose file is one reason to recommend it, with container orchestration as the example. A Dockerfile being present is a second, for building images. The third is container debugging, meaning inspecting logs and using exec. In the reference's quick table of detection patterns, the file to look for is `docker-compose.yml`, which maps to Docker MCP. Your repository meets two of the three conditions.